When an operations team wants to find the risks in how the business runs, judge them, and work out how to reduce them, Claude Cowork has a skill for those three steps. Identifying, assessing, and mitigating operational risks is the job of `/risk-assessment`. A user gets it by adding the Operations plugin, which in organizations where an admin manages plugins might not be available yet.